**`null` programs in `UserProfilePrograms` (Claude API)**

`UserProfilePrograms`, the Claude API object that gives a user profile's standing in each program, can show a program as `null`. A program is a set of capabilities or exemptions that Anthropic approves for the entity the profile represents. There are three cases in which it reads `null`: the profile has no status in the program, the caller's organization is not entitled to read programs, or the response does not report that program. Retrieving the profile reports every program.